When a task depends on how recent a model's built-in knowledge is, four current Claude models split into two pairs. Knowledge is most extensive and dependable through June 2026 for Claude Haiku 5.5 and Claude Fable 5.2. It extends through October 2026 for Claude Sonnet 5.6 and Claude Opus 5.6. Anthropic calls this date the reliable knowledge cutoff.